Tomasz, a freelance front-end developer, has one browser page for a Zoom Realtime Media Streams (RTMS) app. He runs it directly during development and behind nginx under a subfolder in production, and he does not want to edit the socket address for each deployment.

According to the RTMS quickstart in the Zoom plugin (part of Anthropic's knowledge-work-plugins repository), the client's Socket.IO path must match the nginx config whenever the app sits behind a path prefix. The quickstart lets the page URL decide:

```javascript
const socketPath = window.location.pathname.includes('/my-app') 
    ? '/my-app/rtms-socket' 
    : '/rtms-socket';
const socket = io({ path: socketPath });
```

If the current path contains `/my-app`, the socket connects on `/my-app/rtms-socket`, the location nginx proxies. Otherwise it uses `/rtms-socket`. Since `/my-app` is only an example prefix, Tomasz replaces it in both places with the prefix his nginx config uses.